**Q: I've wired up plenty of MCP workflows. Am I right that the Prior Authorization Review Skill fires its provider, diagnosis and coverage lookups concurrently during intake?**

That's right. In the Intake & Assessment subskill of the Prior Authorization Review Skill (anthropics/healthcare repository), three MCP connectors serve as data sources, and they are called in parallel:

- The NPI MCP validates provider credentials, with verification via NPPES.
- The ICD-10 MCP validates diagnosis codes and retrieves their details in a single batch call.
- The CMS Coverage MCP searches Medicare coverage policies (NCDs and LCDs).

The single batch call matches one of the skill's rules, which tells Claude not to call the ICD-10 MCP multiple times for the same codes. All three connectors are required prerequisites for the skill.